The `ci-review` skill of the Claude Security plugin, kept at `plugins/claude-security/skills/ci-review/SKILL.md` in the anthropics/claude-plugins-official repository, defines four named paths under the heading "Environment and Paths (substituted at invocation, use verbatim)". The names are SCRIPTS, REPORT SPEC, PATCH SPEC and PATCH REVIEW BRIEF. Each one points to a location under `${CLAUDE_PLUGIN_ROOT}`. As the heading says, the values are filled in when the skill is invoked, and the skill instructs that they be used exactly as given.